When you write your own self-hosted Claude Managed Agents (beta) worker on the Environments Work endpoints, it must not execute tool calls indiscriminately. The session's permission policy determines which calls it may run. After running an allowed call, the worker reports the outcome in an event, either `user.tool_result` or `user.custom_tool_result`.